**A paste box with no size limit**

One user submits two sentences and the next submits an entire book. If an application forwards both to the Claude API unchecked, its input spend is set by whatever users happen to send. The way to control this is to measure each submission at the point where it enters the system and decide from the result whether it proceeds. The measurement is token counting, used here as an ingestion gate for unbounded user-supplied input.